Two position files sit on Rashid's desktop, one for a digitally produced freight form and one for a scanned copy. The numbers are on very different scales, and he wants to know how anyone tells which units each file uses.

In the pdf skill of the anthropics/skills repository, FORMS.md has the page dimension keys in `fields.json`, the file listing text positions for a non-fillable form, signal the coordinate system. `pdf_width` and `pdf_height` mean PDF coordinates. They belong to Approach A, where coordinates come directly from `form_structure.json`, the output of the structure extraction script:

```json
{"page_number": 1, "pdf_width": 612, "pdf_height": 792}
```

`image_width` and `image_height` mean image pixel coordinates. They belong to Approach B, visual estimation, which uses the refined pixel coordinates from zoom analysis:

```json
{"page_number": 1, "image_width": 1700, "image_height": 2200}
```

Rashid can read the `pages` entry of each file to see which system applies.